A handbook generator at a marine-research institute needs a page naming each access role in one Claude Enterprise organization, with its description. Today someone retypes them after every change. The List Compliance Roles endpoint of Claude's Compliance API returns the roles defined on a single organization, given a Compliance Access Key with `read:compliance_org_data`:

```bash
curl --fail-with-body -sS \
  "https://api.anthropic.com/v1/compliance/organizations/91012d09-e48b-438e-a489-1bebfd8fa6f9/roles" \
  -H "x-api-key: $ANTHROPIC_COMPLIANCE_ACCESS_KEY" \
  -H "anthropic-version: 2026-10-21"
```

The paginated `data` array holds records with an `id` of the form `rbac_role_...`, plus `name`, `description`, `created_at` and `updated_at`. When `has_more` is `true`, the generator passes `next_page` back unchanged as `page`. To refresh one entry whose ID is already known, Get Compliance Role returns that single role under the same scope.